Is every file in a skill's folder mandatory? Tomás asks this while reviewing the Zoom plugin for Claude before his team adopts it, and he also wonders whether he can copy SDK method names from it straight into a release.

The plugin's "Video SDK Web 5-Minute Preflight Runbook" answers both questions about itself. The skill's entrypoint is `SKILL.md`, and the runbook calls itself "an operational convention (recommended), not a required skill file." Tomás can treat it as a useful checklist rather than a structural requirement.

On names, the runbook warns that SDK and API names can drift by version. Before release, current names should be validated against the docs or raw docs, such as https://developers.zoom.us/docs/video-sdk/web/ or `raw-docs/developers.zoom.us/docs/video-sdk/web/` in the repository.